# Design note: network and MCP startup for a Claude Code build job

**Context.** A build job runs Claude Code non-interactively on a machine whose traffic goes through a proxy. The job depends on remote MCP (Model Context Protocol) servers, and we want their tools available at startup.

**Proxy.** Claude Code takes its HTTP proxy server from `HTTP_PROXY` and its HTTPS proxy server from `HTTPS_PROXY`. The job sets both.

**Waiting for servers.** The job sets `MCP_CONNECTION_NONBLOCKING=0`, which makes a non-interactive session wait for MCP servers at startup. A separate wait exists independently of the variable: a `-p` run without `--input-format stream-json` holds the first turn for servers that are still pending, and an explicit `--mcp-config` lengthens that deadline except in the cached-server case. Our job uses `--input-format stream-json`, so it cannot rely on that wait.

**Deadline.** Blocking startup waits for the connection batch and then snapshots the tool list. `MCP_CONNECT_TIMEOUT_MS` sets the length of that wait, 5000 milliseconds by default, and we double it. The variable takes effect here because `MCP_CONNECTION_NONBLOCKING` is `0`; it would also apply to any server marked `alwaysLoad: true`.

**Discovery cache.** When the MCP discovery cache is on, a remote HTTP or SSE server used before can appear with the `cached` status (Claude Code v2.1.221 or later). The cache is off by default, but a gradual rollout can enable it for an account. We set `MCP_DISCOVERY_CACHE=0` so that it stays off regardless; `1` would turn it on.

```bash
export HTTP_PROXY="http://proxy.example.com:8080"
export HTTPS_PROXY="http://proxy.example.com:8080"
export MCP_CONNECTION_NONBLOCKING=0
export MCP_CONNECT_TIMEOUT_MS=10000
export MCP_DISCOVERY_CACHE=0
```